Capping reasoning at a fixed number of tokens isn't how adaptive thinking works on the Claude API. The control for how much Claude reasons in this mode is effort: raise it when requests need more reasoning, and lower it when they don't. If a configuration still carries a token budget, the call is rejected as a 400 `invalid_request_error` that reads `thinking.adaptive.budget_tokens: Extra inputs are not permitted`. The extra input named there is `budget_tokens`, and it has to be removed.